**The four jobs of spiffe-helper**

spiffe-helper, a sidecar utility, does four things. It connects to the SPIRE Agent socket. It fetches a JWT-SVID (a signed JWT carrying the workload's SPIFFE ID) for a given audience. It writes that token to a file. It fetches again before the token expires. For Workload Identity Federation with the Claude API, the audience is `https://api.anthropic.com`, and the file always holds a fresh identity token for the workload to present. Daemon mode is the helper's default way of running.